**Parsing the plain-text response of the transparency log `/checkpoint` endpoint**

Code that reads `GET /v1/compliance/transparency_log/checkpoint`, part of the beta Access Transparency transparency log in Anthropic's Compliance API, receives `text/plain` rather than JSON. A blank line divides the text. Above it, the parser finds the log's origin string in the form `axt.anthropic.com/<organization UUID>`, then a decimal tree size, then a root hash in base64. Below it, each signing key contributes a line made of an em dash (U+2014), the origin and a base64 value, so several such lines are possible. This layout is the C2SP signed note format.